Omar's last committee paper ran long, and reviewers noticed that the early sections read differently from the later ones and strayed from the firm's house layout. He has another due for a proposed investment. Claude for Financial Services handles investment memos: it generates investment committee documentation that includes financial analysis, market research and the investment rationale. Two abilities address Omar's specific trouble. Claude can follow a firm's standard templates, and it can maintain consistency across the different sections of a lengthy document. Omar can give Claude his firm's memo template together with his deal materials and ask for a committee memo that covers the financial analysis, the market research and the reasons for the investment.